The `description` field does the most of the four parts of a Claude Messages API tool definition; the other three are `name`, `input_schema` and the optional `input_examples`. It is plain text that the developer writes and Claude reads when deciding whether to call the tool. A description should run at least three to four sentences, and more if the tool is complex.